# Configurable and fixed constraints on MCP tunnels in Claude Enterprise

Some limits on an MCP tunnel, the feature that makes a private Model Context Protocol (MCP) server available in claude.ai as a custom connector, depend on how you install it. Others depend on your organization's circumstances. Certificates and compliance illustrate the two kinds.

## A constraint that you can change: the beta certificate API

TLS encrypts every request between Anthropic and `mcp-proxy`, the container in your network that routes requests to MCP servers. In a typical install, a second container named `setup` produces the proxy's server certificate and the certificate authority (CA) that signs it. It adds the CA to the tunnel with a setup token so that Anthropic can verify the certificate, and its scheduled runs handle renewal.

The `setup` component depends on the tunnel certificate API, which has beta status. That dependency is conditional. Supplying your own certificates is a supported alternative, and with them `setup` makes no use of the beta API. The alternative comes with rules: the CA and the server certificate that you provide are both bound by the tunnel's certificate requirements.

## A constraint that installation can't change: compliance configuration

Availability is decided at the organization level. Under certain compliance configurations, MCP tunnels in claude.ai aren't offered, and the HIPAA configuration is one such case. An organization running with the HIPAA configuration therefore can't use tunnels in claude.ai even though it holds the Claude Enterprise plan that the feature requires. The choice between `setup`-generated certificates and your own only arises for an organization that is eligible and has received access from its Anthropic account team.